An appliance repair marketplace has built its chat feature on Amazon Bedrock's Converse API. Technicians now want to attach manufacturers' service manuals, which arrive as PDFs, and the lead developer has penciled in a rewrite to the InvokeModel API on the assumption that documents demand it.

That rewrite isn't needed for PDFs. On the `bedrock-runtime` endpoint, Claude's PDF support is available through both the Converse API and the InvokeModel API, so the existing integration can stay.

Other features are what separate the two APIs. Mid-conversation system messages (on select models) and compaction on demand (a beta on supported models) call for InvokeModel.

Two platform constraints affect the manuals whichever API is used. URL sources for documents and the Files API are not supported on `bedrock-runtime`, and Bedrock limits request payloads to 20 MB, which large documents might reach before the token limit.